**File guide to the Sentry triage quickstart**

The Sentry triage quickstart lives at `managed-agents/sentry` in the anthropics/claude-quickstarts repository. It runs a scheduled Claude Managed Agent, an agent that Anthropic hosts, which ranks recent Sentry issues and writes a report. The code requires the `anthropic` package at version 2.0.0 or later.

*Guided entry point*
- `start.sh` installs the Claude Code Sentry plugin, or updates it, and then launches the guided setup.
- `.claude/settings.json`, written by `start.sh`, enables that plugin at project scope.

*Resource definitions and provisioning*
- `agents/sentry-triage.md`, `environments/sentry-triage.yaml` and `vaults/sentry-triage.yaml` describe the agent, the environment and the vault as files for the `ant apply` command.
- `agents/setup.sh` records the Sentry organization and project slugs and runs `ant apply`. It creates the OAuth credential if the vault has none, and on re-runs it syncs the deployment.
- `oauth_setup.py` performs browser OAuth with PKCE, then creates and validates the `mcp_oauth` credential.

*Running the agent*
- `managed_agents.py` holds the code that the scripts share: the client, loading of env values and `sentry-config.json`, the `claude-lock.json` lookup, and event streaming.
- `deploy.py` calls `deployments.create` with a cron schedule, or `update` when an existing deployment needs re-pinning.
- `run_now.py` triggers a run manually, streams the session and downloads the report.
- `runs.py` shows run history and failures.

*Cleanup and notes*
- `teardown.py` archives everything, clears the deployment ID from `.env` and removes `claude-lock.json`.
- `skill.md` contains the mental model, the gotchas, a setup checklist and debugging notes.